# Troubleshooting: an MCP server fails a tool call when an answer is missing

**Applies to:** Model Context Protocol (MCP) servers that use Multi Round-Trip Requests (MRTR) under specification version 2026-07-28. In MRTR, a server asks for more input by returning an `InputRequiredResult` whose `inputRequests` field lists what it wants, and the client retries with the answers in an `InputResponses` object.

**Symptom 1.** The server requested two pieces of information during a `tools/call`, the retry contained only one, and the server returned a JSON-RPC error.

*Cause.* The handler treats an incomplete answer as a protocol error. MRTR separates the two cases. Malformed JSON, an invalid schema or an internal server error SHOULD be reported with a JSON-RPC error response, while necessary input that is absent from the retry SHOULD lead to a further `InputRequiredResult`.

*Fix.* Decide whether the server needs the missing item to process the request. If it does, respond with a new `InputRequiredResult` that requests the missing information again instead of returning an error. A server MAY return `InputRequiredResult` on several attempts at the same request, but it MUST NOT assume that the client will supply the input or retry at all.

**Symptom 2.** The retry contained everything the server asked for plus a parameter it had never requested, and the server rejected the call.

*Cause.* The handler refuses anything unfamiliar in `InputResponses`.

*Fix.* Read the values the operation depends on and skip the rest. For additional, unexpected parameters, the server SHOULD ignore any information that it does not recognize or does not need.